Late on a Thursday, Hana moves her yoga studio's online class page from a full-page meeting to an embedded one. She copies the join options across unchanged, and now joining the class fails even though the password is correct.

The cause is a single letter. In the Zoom Meeting SDK for Web, the two views spell the meeting password parameter differently, a detail the Zoom plugin's zoom-meeting-sdk-web skill calls out. Client View, the full-page option, expects `passWord` with a capital W in `ZoomMtg.join()`. Component View, the embeddable option, expects all-lowercase `password` in `client.join()`.

```javascript
// Client View, in ZoomMtg.join()
passWord: 'meeting-password', // Capital W!

// Component View, in client.join()
password: 'meeting-password',  // Lowercase!
```

Because Hana is now on Component View, she renames the key to `password`. The skill advises checking this spelling, along with signature generation, whenever a join fails.